# Federation Rules in the Anthropic Terraform Provider

The Anthropic Terraform provider, which is in public beta, manages an Anthropic organization as code. One of its resources, `anthropic_federation_rule`, is an authorization rule that binds an external OIDC (OpenID Connect) identity to Anthropic. At token exchange, the rule evaluates its match conditions and mints an OAuth access token for the resolved target. Each token is scoped to one workspace in which the rule is enabled. A rule can be enabled for several workspaces, and in that case the caller picks the workspace at exchange time.

Five arguments are required: `issuer_id`, `match`, `name`, `oauth_scope` and `target`. Five more are optional: `applies_to_all_workspaces`, `deletion_protection`, `description` (free text), `token_lifetime_seconds` and `workspace_id`.

Two of the required arguments describe the two ends of the binding. On the incoming side, `match` holds the conditions that the verified JWT (JSON Web Token) must satisfy for the rule to apply. It has to contain at least one of `subject_prefix`, `claims` or `condition`. A `subject_prefix` that is only a wildcard, such as `*`, does not count. An `audience` on its own is not sufficient, and neither is an `iss` entry in `claims` that equals the issuer's own `issuer_url`.

On the outgoing side, `target` names the identity that minted tokens act as. Currently this is always a service account, written as a nested attribute:

```terraform
target = {
  service_account = { service_account_id = "svac_01SDCCSbTxrXDpWc1phhtcfK" }
}
```

The ID shown is a placeholder.